**Q: What does the flow-down test in vendor-ai-review actually involve?**

It checks whether a vendor's commitments bind the providers beneath it. The `vendor-ai-review` skill in Anthropic's claude-for-legal repository tells Claude to run it on each flagged stacked-vendor term, especially training-on-data, data retention, subprocessor changes and liability. There are four steps:

1. Search the contract for flow-down language.
2. If it is present, quote it, verify that it covers the flagged term, and flag whether it is enforceable.
3. If it is absent, produce a specific redline (a proposed contract edit) requiring it.
4. Flag the gap with a severity.

The skill rejects a bare note to "check upstream terms" and insists that Claude do the check. It puts this bluntly: "Escalate and check upstream" is where compliance dies.